**I maintain a separate routing model for each language we support, and I've always believed that's unavoidable. Still true with Claude?**

Not with Claude. Your setup is typical of traditional ML, which generally requires either a separate model or an extensive translation process for each supported language. Claude's multilingual capabilities allow it to classify support tickets in various languages without separate models and without those extensive translation processes, which streamlines support for a global customer base.

Needing multilingual support without maintaining separate models is one of the indicators for picking an LLM such as Claude over traditional ML. Language can still matter as a routing criterion, since it might influence where a ticket goes or how it is prioritized alongside the customer's intent.